After assigning seats that include Claude Code, an administrator on Claude Enterprise will want to see how the tool is being used throughout the organization. Usage can be followed on every surface, covering Claude.ai as well as Claude Code. For the Claude Code usage analytics specifically, the path to follow is Analytics > Claude Code.